**Auto mode and delete commands in Claude Code 2.1.359**

Auto mode in Claude Code 2.1.359 (January 5, 2027) began deciding more deletes that it had previously refused, such as:

```
ssh host "cd dir; rm -rf $DIR/*"
```

Self-hosted runners can keep refusing these. Add a deny rule for any one Bash command, for example `Bash(shutdown:*)`, to the managed settings in effect on the runner. Those are the server-managed settings if your sessions receive them. Otherwise, put the rule in the runner's `managed-settings.json`.